A corporate secretary remembers that the board named a finance chief a few times over the years, but she cannot recall which approval is the best model for a new hire.

If a consents repository (the company's store of earlier written consents) is connected, Step 2 of the written-consent skill handles the search. The skill belongs to the corporate-legal plugin in Anthropic's claude-for-legal repository. It tells Claude to search by action type keyword, for example "officer appointment", "equity grant" or "bank authorization", and return the most recent matching consent.

When multiple close matches exist, Claude instead asks her to choose, using this format:

```
I found [N] prior consents that look like this:

1. [Consent title / description] — [Date]
2. [Consent title / description] — [Date]

Which one is closest to what you need? Or should I use the most recent?
```